How long does the transcript of a Claude Managed Agents session last? It persists up to the moment you delete it, because sessions hold state. In eligibility terms, Managed Agents and its beta webhooks are marked as not eligible for ZDR, short for zero data retention. Self-hosted Managed Agents running under Legacy ZDR are the only case outside that rule.